A partnerships coordinator has just been given an AI tool that can carry out tasks, and he is unsure what to hand it first. His instinct is to start with small chores he could finish over a coffee.

Matt Brown, Zapier's Senior Manager of Influencer Marketing, gave different advice in Anthropic's Q&A about Claude Cowork. He does delegate routine work to Cowork: inbox triage, meaning classification, drafts and archiving, along with multi-step jobs such as validating YouTube descriptions and submitting creator forms. But he said the real shift is bigger. His advice to anyone starting out was to "stop using it for tasks you can already do in five minutes" and to bring it "the messy, technical problems you've been putting off because they felt like they needed an engineer." Brown himself used Cowork to build a live influencer marketing dashboard.